### Three raw JSON accessors on a Go response

**Question:** I keep mixing up the raw JSON calls in the Anthropic Go SDK. Could someone lay out which one reads what?

**Answer:** There are three, and each gives you raw JSON as a string. Below, `message` is a response struct, such as the result of `client.Messages.New()`:

```go
whole := message.RawJSON()
known := message.JSON.ID.Raw()
extra := message.JSON.ExtraFields["my_field"].Raw()
```

`RawJSON()` covers the entire Claude API response. For a property that the struct defines, such as `ID`, call `Raw()` on its entry under `JSON`. For a property that the struct doesn't define, look up its name in `JSON.ExtraFields` and call `Raw()` on that entry. These calls are how you reach undocumented response properties.